Every row in a genealogy tool's activity log says "operation: None". The log is meant to show hobbyists what Claude did on archive websites, and the Python code fills that column from `block.input.get("action")`.

Calls from the browser use tool (`browser_toolset_20260801` in the Messages API) have no `action` field. The toolset consists of member tools, and each `tool_use` block names its member directly in `name`, such as `navigate` or `left_click`. The block is tagged `"toolset_name": "browser"`, and `input` holds only the parameters belonging to that member:

```json
{
  "type": "tool_use",
  "id": "toolu_01NRLabsLyVHZPKxbKvkfSMn",
  "name": "navigate",
  "toolset_name": "browser",
  "input": { "url": "https://example.com/docs" }
}
```

The log should therefore take the operation from `block.name` and print `block.input` as its details, which here is just the URL.